**Q: Drawing a state diagram for our Claude Managed Agents client. In the state where the budget has run out, I greyed out "continue runs" and left "stop runs" enabled. Correct?**

Grey out both. In Managed Agents (beta), stopping dynamic workflow runs and continuing them use the same mechanism: a `user.message` that asks the agent to do it. While the session is `idle` with `budget_reached`, any `user.message` returns 400, whichever of the two it asks for.

The way out of that state is to raise the budget or remove it. Once that is done, send the stop or continue message. A `user.interrupt` is no substitute for the blocked stop action, since it ends no run, and neither does any other event your client sends.